Writing help text for a consulting firm's mobile app, a technical writer named Fatima is handed three uppercase names from the developers' code and asked to explain in plain language what each one lets a person do in an embedded Zoom meeting.

These are the Zoom Meeting SDK's feature constants for AI Companion, Zoom's collection of AI-powered meeting features. The AI Companion Integration guide in the partner-built Zoom plugin (anthropics/knowledge-work-plugins) defines them this way. `QUERY` stands for asking AI Companion questions. `SMART_SUMMARY` is meeting summary generation. `SMART_RECORDING` covers smart recording highlights.

In the guide's Android example, these are the features listed next to `getAvailableFeatures()` on `InMeetingAICompanionController`:

```java
AICompanionFeature[] features = aiController.getAvailableFeatures();
// Features: QUERY, SMART_SUMMARY, SMART_RECORDING
```

Fatima can write one help entry for each of the three.